Replit is a place where anyone can take an idea and build it in natural language, with no coding experience required. Anthropic's Problem Solvers page, which features Replit among the companies building on Claude, puts its user count at over 50 million and says many of those users are discovering for the first time that they have permission to build.